`configs` and `default_config` split the work of setting permission policies on an MCP toolset in Claude Managed Agents (beta). Put `always_ask` in `default_config` (`defaultConfig` in Java and PHP, `DefaultConfig` in C# and Go), then set `auto` for each individual tool in `configs` (`Configs` in C# and Go). Any tool lacking its own policy, including one the MCP server adds later, then waits for approval. The exception among named tools is one that changes data in ways you cannot undo outside the sandbox: it gets `always_ask` in place of `auto`.